**We don't log request bodies. Can I still learn why Claude's thinking blocks are reported with `prefix_binding_mismatch`?**

Often, yes: ask the Claude API to fail instead. Resend the request with `thinking.block_binding.prefix_mismatch_behavior` set to `"error"` and the beta header `anthropic-beta: thinking-binding-controls-2026-08-01`:

```json
{
  "thinking": {
    "type": "adaptive",
    "block_binding": {
      "prefix_mismatch_behavior": "error"
    }
  }
}
```

A thinking block whose preceding content changed then produces the 400 error "The block is bound to a different conversation". Read on for the sentence that says what differs, such as `system`, `tools`, or the first message that doesn't match. That sentence appears only where the API can tell what changed, so it might be missing.